The CDK stack in anthropics/riv2025-long-horizon-coding-agent-demo, the archived AWS re:Invent 2025 demo repository, sets up three observability resources for the Claude Code Agent that it deploys. A CloudWatch log group collects container logs, and its retention period is configurable. CloudWatch alarms raise alerts on CPU utilization and memory utilization. Container Insights supplies detailed metrics for ECS, the container service on which the agent runs.